**A tempting shortcut when the operator account lacks the scope for usage reads**

After learning that a Linked billing app's operator service account is the wrong credential for the Usage and Cost Analytics API, a developer might think of editing its federation rule to add the missing scope. Don't. The account that bills customer requests would then hold access to every part of the Admin API. In this Claude Platform OAuth beta, read usage with an Admin API credential that belongs to something other than the operator account, and keep off that account the scope in question, `org:admin`.